**A state machine for a kitchen-remodel estimator**

A remodeling app tracks each second opinion its estimating agent requests as "started", "answered" or "closed". The developer marks it answered once it closes, and some records end up with no guidance attached.

Each advisor consultation in Claude Managed Agents (beta) runs in a thread named `anthropic.advisor`. The platform spawns it, and it terminates itself when the consultation completes. The typical event order is:

1. `session.thread_created`
2. `session.thread_status_running`
3. `agent.thread_message_received` (the advice)
4. `session.thread_status_idle` (`stop_reason: end_turn`)
5. `session.thread_status_terminated`

The advice isn't guaranteed to arrive before events 4 and 5, so neither proves delivery. The app should set "answered" only on `agent.thread_message_received` and accept that event even after "closed". A failed consultation or a session-level interrupt can also leave a record without advice. Amazon Bedrock doesn't offer advisor models.